**Q: I came across "Workshop: staff a research desk with agents" in an Anthropic repo. What is it, and how does it differ from their coding workshop?**

It is the Research Desk workshop, kept in the `research-desk/` folder of Anthropic's GitHub repository anthropics/cwc-workshops. It is billed as the financial edition of the Claude Managed Agents workshop for the AI.Engineer World's Fair.

In the coding workshop, one agent got a standing job on a repository. The Research Desk workshop builds the other shape of long-running agent system, which it calls a "desk": many agents do parallel work and pool what they learn into shared memory, and a single agent that you simply talk to coordinates them. All of this sits behind a web console, and the console's server does the orchestrating.